**Our org never got MCP tunnels access, but an old research preview tunnel's credential leaked. How do I pick the procedure?** *I see a Beta badge in claude.ai and not much else.*

Ignore the **Beta** badge. For a research preview tunnel, the banner or token on its page decides the response. Because your organization lacks access to MCP tunnels, the page shows a **Tunnel token** instead of a banner or **Beta token**, and what you can do with it settles the choice:

| What the Tunnel token allows | Steps to follow |
|---|---|
| Showing its value | The "This is a beta tunnel" steps |
| Only rotating it | The **Beta token** steps |

Choose carefully, since the "This is a beta tunnel" steps archive the tunnel permanently.